A QA tester starts a demo shop on her laptop and browses the catalog. Some products have photographs, while others show only an emoji in a tile. She begins drafting a bug report about missing images.

The report is unnecessary, because the behavior is deliberate. She is running the retail example from the anthropics/commerce-agents GitHub repository, started with this command, which serves the API on port 8000 and the storefront on port 3000:

```bash
python scripts/run_demo.py retail
```

Product photos sit in `examples/retail/storefront-web/public/products/`. The `IMAGE-CREDITS.md` file there states that products without an image in that directory intentionally fall back to the storefront's built-in emoji tiles. Its table lists nine image files, among them `AR-1106.webp` for the ACME Select 1080p Webcam with Auto-Framing. When she sees an emoji tile for a product that has no image in the directory, the storefront is working as intended.